A whole-class phase in the science teacher plan of Anthropic's `k12-lesson-differentiation` skill is headed `[Phase Name — whole class]` and covers a stage of the lesson where all students work together. It lists the teacher's facilitation moves, the key questions and what not to do. When the lesson is confirmed to use the OpenSciEd curriculum, two items are added: a move for updating the consensus model and a reference to the Driving Question Board (DQB).